**How long is the mixed-algorithm window?**

*We'll watch login errors while switching our Sign in with Claude app from ES256 to RS256. How long should we expect noise, and can we avoid it?*

Allow up to 2 minutes, which is the time within which the switch in the Claude Console takes effect. Until it does, any ID token might be signed with ES256 or with RS256. You can prepare by accepting both algorithms during that period, if your library or service allows it. A library that accepts only one algorithm might reject a sign-in in those minutes, so some failed logins are possible there. Sign in with Claude is a Beta Service, and its behavior can change.